A biostatistician reviewing a draft oncology protocol sees that some patients may vanish midway through the study. She needs to know who gets told and whether those patients' results still count.

Anthropic's clinical-trial-protocol skill, in the anthropics/healthcare repository, answers both questions for participants lost to follow-up (LTFU), meaning those who miss scheduled visits and cannot be contacted despite documented attempts. For reporting, the sponsor is notified of the LTFU, and the IRB (institutional review board) is informed per IRB requirements.

For analysis, LTFU participants remain in the intent-to-treat (ITT) analysis. Their data are used up to the last contact, and the missing data are handled per the statistical analysis plan. Claude writes these rules into subsection 7.3 during Step 3. The skill warns that its generated protocols do not substitute for professional biostatistician review.